The morning after an app update, a front-end developer at a shipping company found that the staging site no longer loaded inside Claude Desktop. The site asks each machine to identify itself with a certificate.

The cause was a breaking change in Claude Desktop v5.11492.0 (2026-11-12). From that release, the built-in browser and preview panes sent a client certificate only to sites listed in the managed configuration key `builtinBrowserClientCertificateHosts`. Other sites that required one stopped loading there.

The fix belonged to the administrator, who had to add the staging site to that list through machine-wide device management. Behind a proxy that required a certificate, the proxy had to be listed as `host:port`. If the proxy asked during each site's own connection, the entry to use was `*`. A device with no device management could not list any site.